Get Plugin (`GET /v1/organizations/plugins/{plugin_id}`), in the Claude API's Plugins API for Claude Enterprise organizations, has a rate limit of 300 requests per minute. The count is kept for the organization in which the key was created. When the key has no organization of its own, the count is kept for the parent organization. The limit is not reserved for this endpoint: all Plugins API `GET` requests and all Plugins API validation requests share it.